**New to MCP here. If a tool returns an empty string as its text, is it fine for my Python client to forward that to Claude unchanged?**

No. Anthropic's Messages API rejects empty text blocks, so they need to be removed before the `tool_result` (the block that carries a tool's output back to Claude) is sent. The Python "Build an MCP client" tutorial first converts each MCP block into a Messages API block, then filters the list:

```python
content = [block for block in content if block.get("text") != ""]
```

At this point `content` is a list of dictionaries such as `{"type": "text", "text": "..."}`. Text blocks holding an empty string are dropped. Image blocks have no `text` key, so the filter keeps them.